# Worked example: two load tests from the MCP Inspector CLI

An MCP server exposes a tool named `search` that takes a `query` argument. Two runs answer two different questions about it. In both commands, `<server>` stands for the server being inspected.

**How does the tool hold up with 20 simultaneous calls for half a minute?**

```bash
mcp-inspector --cli <server> --method tools/call --tool-name search \
  --tool-arg query=mcp --load --load-concurrency 20 --load-duration 30
```

`--load-concurrency 20` allows up to 20 calls in flight at once, double the default of `10`. No `--load-rate` is given, so the rate stays at its default, unlimited. After 30 seconds the Inspector stops *starting* calls. Those already in flight are allowed to finish, so the run can end somewhat after the 30-second mark.

**How does it behave over exactly 500 calls at a controlled pace?**

```bash
mcp-inspector --cli <server> --method tools/call --tool-name search \
  --tool-arg query=mcp --load --load-requests 500 --load-rate 50
```

`--load-requests 500` ends the run once 500 calls have been started. `--load-rate 50` starts at most 50 calls per second, counted across all workers and spaced evenly. Concurrency is not specified, so at most 10 calls are in flight. The default duration of `10` seconds applies only when `--load-requests` is absent, so it does not cut this run short.

The two stopping flags can also be used together. A command with both `--load-requests 500` and `--load-duration 30` ends at whichever limit is reached first, which may leave fewer than 500 calls started.